**The `operation` field on a Managed Agents memory version**

`operation` is a field on every memory version in Claude Managed Agents (beta). A memory version is the immutable snapshot recorded each time a memory, meaning a text document in a memory store, is mutated. The field identifies the kind of mutation behind the snapshot and takes one of three values:

- `created`
- `modified`
- `deleted`

ListMemoryVersions also accepts `operation` as a filter.